More than 75% of the questions posted in one of Anthropic's own data channels over a month were answered by Claude, usually inside a minute or two, by Anthropic's account. The answers drew on governed data and on the analysts' own definitions, which Anthropic keeps in a versioned repo that Claude reads again for each conversation. The figure covers a single channel and a single month, and it describes Claude Tag, Anthropic's product for working with Claude in Slack.